**Choosing how to connect Claude Security to your workflow**

Different needs point to different integrations in Claude Security, the vulnerability scanner in Claude.ai that Claude Enterprise accounts can use in beta. When findings (reported vulnerabilities) should be tracked and resolved in a ticketing, vulnerability management, or reporting tool, use the Claude Security API. If an engineer wants to fix and resolve a finding during a single session in Claude or Claude Code, the Claude Security connector fits. For real-time alerts about new findings, set up webhooks.